**Sample Email: Asking for Approval After a Claude API Cost Review**

*A model message for the point where `/claude-api cost-optimize` has produced a report and nothing has been run yet.*

Subject: Claude API cost review, two decisions needed

Hi Priya,

The report is attached. Its last part lists the next step and approvals needed, which the required skeleton places at the end. That part holds a measurement budget ask, an eval prerequisite, or "no changes recommended". We have the first two.

**1. Measurement budget.** The prompt caching change is written but untested, because no runs have been approved. Until they are, it stays a proposal.

**2. An eval.** Lowering `effort` is a tradeoff lever, meaning it gives up some capability for lower cost, and we have no eval to check it against. It also stays a proposal. Both entries state expected savings and published quality cost, so you can weigh them now.

For the eval, the cost workflow includes a minimal recipe, and `/claude-api build-eval` produces a fuller one. Once an eval exists we have a choice. The workflow's validation step will measure the levers already on our shortlist. Alternatively, `/claude-api hillclimb` with the goal "Cut cost per request" will run its own search.

You asked about the Batch API. It is under "Levers skipped" with the reason: our users wait on the response. Tool search is there too, since our schemas total under roughly 10K tokens, where the search step is overhead. That list would also include anything dropped for platform availability. It is kept so that whoever reviews costs next does not reopen settled questions.

Thanks,
Tomas